A full batch review built on poorly defined columns may have to be thrown out. To spare the user that, Claude is instructed to test the column schema on 3–5 documents before processing the rest: show the resulting rows, adjust the schema, run the sample again and get confirmation. "Do not fan out to 200 documents on an untested schema," says the tabular-review skill, part of Anthropic's corporate-legal plugin in the claude-for-legal repository.